A backend developer notices that her coding assistant reads long tool results when it needs only a line or two from each. She wonders whether Anthropic has shipped anything that cuts down on that reading.

It has. On November 12, 2026, Anthropic announced Code Mode for Claude Code as a beta. Code Mode is an experimental opt-in: Claude writes JavaScript that calls the user's tools, including MCP tools, and reads back only what it needs. That is how the feature trims tool output.

Because it is opt-in, the developer has to turn it on herself. She sets the environment variable below and runs `claude` on version 2.1.323 or later, after checking the other requirements in the Code Mode docs.

```
CLAUDE_CODE_EXPERIMENTAL_CODE_MODE=1
```